**Getting hook and mod approvals to work again**

If a Claude Code mod handling `tool.check` can block file edits but can't approve them, or any other call that isn't read-only, check the session's permission mode. Two actions end the restriction, for hooks as well as mods: approving the plan, or changing to a different permission mode. The restriction belongs to plan mode.